Using Claude programmatically, whether from a CI/CD job or from a custom automation workflow, is made possible by the Claude Code CLI (command-line interface) and the Agent SDK. These two components sit underneath the GitLab integration, which is called Claude Code for GitLab CI/CD and is in beta. A GitLab job that runs Claude Code therefore relies on the CLI and Agent SDK to do its work.